**The single Enterprise seat model: when legacy organizations move to it**

The single Enterprise seat model replaces the Chat and Chat + Claude Code seat types that some existing usage-based Claude Enterprise organizations still have. An organization that sees those two types in Organization settings > Members transitions at its next contract renewal. HIPAA-ready Enterprise organizations do not make this move, because they are provisioned with separate Chat and Chat + Claude Code seats and are not eligible for the single seat.